**Telling an access error from a Legacy (disabled) channel in Claude Tag**

Whether Claude answered in Slack helps sort a Claude Tag problem. Suppose Claude replies but reports that a repository or connected service is out of reach, or the request calls for a capability missing from the sender's seat. That pattern usually falls under access and connection errors. Silence or a notice is another matter, and one configuration that produces it in place of an access error is a channel left on **Legacy (disabled)**.